**Does this workload respond to effort? Ask the old model**

Whether a Claude app's eval results shift when effort changes can be checked without touching the new models. Rerun the model being migrated from at a different effort setting, for just one or two inexpensive cells, and compare with the baseline. Baseline transcripts alone cannot answer this, so it is the one profiling signal that costs extra. The check comes ahead of all grid spending and supplies the effort-sensitivity reading for the round-0 diagnostic.